An on-call engineer at a food delivery startup is debugging one strand of a long assistant run. She wants that strand's history alone, and she also hoped to post a message straight into it from her Go script.

The Anthropic Go SDK (anthropic-sdk-go) supports the first wish through the beta method `client.Beta.Bedrock.Sessions.Threads.Events.List`. It takes a context, the thread ID and params, and calls GET /v1/sessions/{session_id}/threads/{thread_id}/events.

```go
// params is an anthropic.BetaBedrockSessionThreadEventListParams
events, err := client.Beta.Bedrock.Sessions.Threads.Events.List(ctx, threadID, params)
```

The result is a `*pagination.PageCursor[anthropic.BetaManagedAgentsBedrockSessionEventUnion]`, the same type that the session-level `Sessions.Events.List` returns.

Her second wish has no matching method. Thread events offer only `List` and `StreamEvents`, with no `Send`. The `Send` method exists on `client.Beta.Bedrock.Sessions.Events`, where it takes a session ID and calls POST /v1/sessions/{session_id}/events.